Priya took over the platform team at a logistics company and inherited a spreadsheet of the automated accounts her organization uses with Claude, such as the bot that runs deployments. The spreadsheet is months old, and she wants the current list straight from Anthropic.

The Claude API has an endpoint for this in its beta organization API: List Service Accounts. A GET request to `/v1/organizations/service_accounts` lists the service accounts in the caller's organization.

```bash
curl https://api.anthropic.com/v1/organizations/service_accounts \
    -H 'anthropic-version: 2026-10-21' \
    -H "Authorization: Bearer $ORG_ADMIN_TOKEN"
```

Here `$ORG_ADMIN_TOKEN` holds an OAuth access token with the `org:admin` scope, which the endpoint requires. Admin API keys are not accepted. The response comes one page at a time, 20 accounts by default, and archived accounts are left out unless Priya adds `include_archived=true`.